For a museum's command-line trivia tool, Arjun wants to send a visitor's question, print the reply, and exit cleanly when the agent finishes. On Claude Managed Agents (beta), a Python event loop covers it. The stream is opened first, the question is sent as a `user.message`, and then events are read:

```python
with client.beta.sessions.events.stream(session.id) as stream:
    client.beta.sessions.events.send(
        session.id,
        events=[{"type": "user.message",
                 "content": [{"type": "text", "text": question}]}],
    )
    for event in stream:
        match event.type:
            case "agent.message":
                print("".join(
                    block.text for block in event.content if block.type == "text"
                ))
            case "session.status_idle":
                if event.stop_reason and event.stop_reason.type == "end_turn":
                    break
```

On `agent.message`, the text blocks in `event.content` hold the reply. The loop ends on `session.status_idle` only when `event.stop_reason` is set and its type is `end_turn`.